**My trace writer emits a `thinking` role for Claude's reasoning and nests tool arguments inside the assistant turn. Close enough?**

Both need changing for the `/claude-api build-eval` trace format (`traces/<id>_rep<k>.json`). There is no `thinking` role. Extended thinking goes in an optional `thinking` field on whichever turn came right after it, either an `assistant` turn or a `tool_call` turn. Tool use is also un-nested: each call is a separate `tool_call` entry with the tool's `name` and the pretty-printed arguments as `content`, and each result is a separate `tool_result` entry.

```json
[
  {"role": "user", "content": "Is it raining in Oslo?"},
  {"role": "tool_call", "name": "get_weather",
   "content": "{\n  \"city\": \"Oslo\"\n}",
   "thinking": "Need live conditions."},
  {"role": "tool_result", "content": "{\"rain\": true}"},
  {"role": "assistant", "content": "Yes, it is raining in Oslo."}
]
```